**What has to change in existing response parsing?**

Nothing has to change. When the Claude API briefly remembers a conversation on its side, it still answers with the usual message, and the call still goes to `POST /v1/messages`. The differences are on the sending side: one new request field named `thread`, and the beta header value `message-threads-2026-08-12`. Attach that header to the first request and to each one after it, for as long as the conversation stays on the server. This beta feature of the Messages API is called message threads.